**Where do conversations live when the agent runs on Modal?**

I thought serverless meant the disk is thrown away, so I expected my Claude Agent SDK sessions to vanish. How does the cookbook's Modal version remember anything?

**Answer:** In the Claude Cookbook recipe "Hosting your agent", the Modal tier mounts a `modal.Volume` at `/data` and applies the same `CLAUDE_CONFIG_DIR` trick as the Docker tier, so sessions (the conversation history the SDK writes to disk) land on that volume:

```python
volumes={"/data": sessions_volume},
```

There is one caveat. When many sandboxes write at the same time, you may run into issues with the Volume's commit semantics. If that happens, swap in a SessionStore, an adapter that mirrors transcripts to shared storage such as S3, Postgres or Redis. The Kubernetes tier and production deployments use a SessionStore as well.